`mcp-tunnel` is unsafe to reuse as an install name once a Claude Enterprise MCP tunnel stack is already running under it. A second install with the same name can replace the stack that is running. Don't change the existing install. Choose a different name for the new one instead, such as `mcp-tunnel-3`, and substitute it in the steps and commands for the new install only.